What Delete project reaches stops short of published artifacts and local files. When this Compliance API endpoint deletes a project in claude.ai's new projects experience, artifacts that the project's sessions published remain. Files that those sessions left on users' computers remain too, as do files they left on self-hosted runners. The endpoint is limited to Claude Enterprise organizations and requires a Compliance Access Key with the `delete:compliance_user_data` scope.